# Worked Example: Reviewing a Command Before Marketplace Release

Suppose an author has a personal Claude Code slash command that copies a file to the clipboard and wants to publish it in a marketplace. The author reviews it against the best practices in `marketplace-considerations.md`, part of the plugin-dev plugin's command-development skill in anthropics/claude-plugins-official.

The command currently contains this line:

```markdown
!`pbcopy < file.txt`
```

**Design check.** The line is macOS-specific, so the command fails the Universal principle, which asks it to work across platforms and environments. The author adds detection for `pbcopy`, `xclip` and `clip.exe`. To be graceful, meaning it degrades gracefully when a feature is unavailable, it prints "Clipboard not available on this platform" when none is found. To be self-contained, it keeps dependencies minimal and states its requirements clearly.

**Presentation check.** For discoverability, the author gives the command a clear name, a good description and searchable keywords. For a professional result, the author polishes the output and keeps branding consistent with the rest of the plugin.

**Quality check.** The guidance has five Quality Standards, and the author takes each in turn:

1. **Complete:** the command is fully documented and every feature works.
2. **Tested:** it works in real environments with edge cases handled. The file's pre-release checklist names macOS, Linux and Windows (WSL).
3. **Secure:** it has no vulnerabilities and its operations are safe.
4. **Performant:** it runs at reasonable speed and uses resources efficiently.
5. **Ethical:** it respects privacy and user consent. If the author later prepares usage analytics, the guidance's notes call for no personally identifiable information, aggregate statistics only and a respected user opt-out.